A curriculum coordinator at a language school insists that he removed last term's syllabus from a Claude project, yet colleagues still see it. Priya, who handles IT for the school, wants to know whether his attempt went wrong.

She can check the Compliance API activity feed at `GET /v1/compliance/activities`. When a request to delete a document from a Claude project fails, the feed records `claude_project_document_deletion_failed` (object `ClaudeProjectDocumentDeletionFailed`).

```
GET /v1/compliance/activities?activity_types[]=claude_project_document_deletion_failed
```

The required `claude_project_id` names the project that the deletion targeted, so Priya filters the results on it first. Two other fields are optional and nullable. `claude_project_document_id` is the tagged ID of the targeted document, for example "claude_proj_doc_01HX...", and `filename` holds the document's name when it is known. Either one may be missing or null, so her script reads both defensively.